Windmill HR, the Claude marketplace connector for the Windmill performance review platform, lists nine tools whose names start with `feedback_`. Three of them share the longer prefix `feedback_requests_`, and one refers to shoutouts. The nine names are:

```
feedback_create
feedback_delete
feedback_edit
feedback_load_visibility_setting
feedback_query
feedback_requests_cancel
feedback_requests_create
feedback_requests_query
feedback_shoutouts_load_config
```